Twelve hours of prototyping work shrank to about 20 minutes, Notion product manager Eric Liu told Anthropic, and that was with an early prototype. In one episode he had roughly 30 prototyping tasks on Notion's task board and dragged them all to start. Every prototype was made by the time he returned from getting a snack, after which he and someone on his team refined the output inside Notion. The product underneath this workflow was Anthropic's Claude Managed Agents.